**I want three independent reviews of the same code change in Managed Agents. Do I have to create three reviewer agents and roster them all?**

One is enough. In a Claude Managed Agents (beta) multiagent session, a single agent in the lead's roster can be spawned many times. Each spawn runs in its own thread, a context-isolated event stream with its own conversation history, and threads run in parallel in the same container.

Create one read-only reviewer, add its ID to `predefined_agents` under `subagents` in the lead's `multiagent` block, and have the lead send the same review brief to several reviewer threads. That gives independent passes over the change. The reviewer's `description` can mention this use, for example: "Spawn several on the same change for independent reviews."